# Where to look for a tool's span depends on who ran it

Hunting for a tool call in an OpenTelemetry trace of Claude Messages API traffic starts with asking where the tool executed. If the Claude API ran it, which is true of server tools and MCP connector tools, open the request's server span and look for a child such as `anthropic.tool_use web_search`. If the Anthropic SDK's tool runner ran it in your application, check the gap after one request ends and before the next begins. There, with SDK tracing set up, `anthropic.messages.tool_runner` has a child such as `anthropic.custom_tool_use get_weather`.